**Q: I'm fairly new to this and need to check, and possibly change, the data controls on one of our Google projects. Does the Anthropic Rust SDK reach that, and how is the project identified?**

It does, through a long accessor chain in the beta namespace: `client.beta().organization().providers().google().projects().data_controls()`. The resource has two methods. `retrieve(DataControlRetrieveParams)` reads the data controls with GET, and `update(DataControlUpdateParams)` changes them with POST. Both use the path `/v1/organizations/providers/google/projects/{project_number}/data_controls`, so the Google project is identified by its `project_number`. Each method returns `BetaGoogleManagedProjectDataControls` when awaited.

```rust
// params: DataControlRetrieveParams -> BetaGoogleManagedProjectDataControls
client.beta().organization().providers().google().projects().data_controls().retrieve(params).await
```